**Letting Claude operate a member's computer through Claude Desktop**

For Claude to use someone's computer via Claude Desktop, an Enterprise admin has to enable a beta capability that starts disabled and is reaching organizations gradually. It appears under Organization settings > Capabilities, with a per-role grant under Organization settings > Roles > Capabilities. The role grant isn't enough alone: the member must also hold Chat and Cowork unified (the merged chat and Cowork experience), which can come from that role or a different one. The capability is Computer use (beta).